Kofi coordinates volunteers for a food bank and is writing his first Claude Code plugin command, one that files Asana tasks. He has filled in the settings at the top of the file and wonders what to write beneath them.

The example commands in the tool-usage reference of the plugin-dev toolkit's mcp-integration skill give a model. They name the MCP (Model Context Protocol) tool in full twice: in `allowed-tools`, the frontmatter list of pre-allowed tools, and again inside numbered steps in the command body.

```markdown
---
description: Create a new Asana task
allowed-tools: [
  "mcp__plugin_asana_asana__asana_create_task"
]
---

# Create Task Command

To create a task:
1. Gather task details from user
2. Use mcp__plugin_asana_asana__asana_create_task with the details
3. Confirm creation to user
```

The flow is to gather details, call the tool with them and confirm the result. A longer example in the reference lists the details to gather: title (required), description, project, assignee and due date.